A slide in Claude Desktop on third-party (3P) 20.3155.0 or later may show only a link to a video even though no admin has set `artifactsEmbeddedVideosEnabled` to `false`. Three other conditions cause this. Claude for Government has videos off by default. A HIPAA-ready organization on the Enterprise Admin Console gets links rather than playback. So does any deployment that turns off non-essential services by setting `disableNonessentialServices` to `true`:

```json
{
  "disableNonessentialServices": true
}
```